Ingrid teaches a programming course and gives students an agent, built on the Claude Agent SDK, that helps with assignments. It must never modify the folder holding the grading tests. She wonders whether she has to kill the whole run when such an edit is attempted, and whether Claude would learn why nothing happened.

A `PreToolUse` hook handles this at the level of the single call. Hooks are callbacks that fire at specific points in the agent loop, and they can short-circuit it. When a `PreToolUse` hook rejects a tool call, the tool does not execute, and Claude receives the rejection message instead. Ingrid's callback can reject any `Edit` call aimed at the grading folder, so the files stay untouched and the rejection message is what reaches Claude. The event exists in both the Python and TypeScript SDKs.